# Who can assume the role: the `aud` condition in the Claude Office add-in's Bedrock setup

When the Claude Office add-in calls AWS Bedrock directly, it presents an Entra ID token to assume an IAM role named `ClaudeBedrockAccess`. The setup wizard in Anthropic's claude-for-msft-365-install plugin writes two policies for that role: a trust policy that says who may assume it, and a permissions policy that says what it may do.

The trust policy allows `sts:AssumeRoleWithWebIdentity` for the Entra OIDC provider, with a `StringEquals` condition on `<issuer>:aud`. A token's `aud` value is the client ID of the app that the add-in signed in as. This condition is the security boundary, because it means that only tokens Azure minted for the Claude add-in can assume the role.

The expected value sits in a shell variable that feeds both the condition and the OIDC provider's client ID list. Its default is Anthropic's app:

```bash
CLAUDE_APP_ID="c2995f31-11e7-4882-b7a7-ef9def0a0266"
```

That default is wrong when a manifest carries the organization's own Entra app through `graph_client_id`. The add-in then signs in as that app, the ID token's `aud` is that app's client ID, and AWS rejects the token unless the ID is listed. In that case `CLAUDE_APP_ID` takes the organization's app ID. If one manifest uses the organization's app and the other uses Anthropic's, both IDs appear in both places: `--client-id-list "<id1>" "<id2>"` on the provider, and `["<id1>", "<id2>"]` as the value of the `aud` condition.

Permissions come from the `BedrockInvoke` policy. It allows two actions, `bedrock:InvokeModel` and `bedrock:InvokeModelWithResponseStream`, on two resource patterns: `arn:aws:bedrock:*::foundation-model/anthropic.*` and `arn:aws:bedrock:*:<account>:inference-profile/us.anthropic.*`.